**Before an Owner points review rules at another repository**

After an acquisition, Mei wants the new subsidiary's GitHub organization to follow rules kept in a repository that the parent company's GitHub organization owns. She is an Owner of the Claude organization and wonders whether that role is enough.

For Claude Approvals, it takes more. Before an Owner can pick another config repository (the repository holding the organization policy) for a github.com organization, they must connect their GitHub account in the browser. That account must be a member of the GitHub organization that the policy applies to, here the subsidiary's.

Because a different github.com organization owns the new config repository, Mei's account must be a member of both GitHub organizations. With that in place, she picks the **Config repository** under **Organization settings > Claude Ship**, by clicking **Edit** on the GitHub organization's row.